**"Can view" and "Can edit" in shared Claude projects**

These are the two permission levels for members of a shared project on Claude Team and Enterprise plans. "Can view" lets a member see the project's contents, knowledge and instructions and chat within the project, without being able to edit it. "Can edit" lets a member modify project instructions and knowledge, update member settings, add project tags (beta) on Enterprise plans, and actively contribute to the project.